The LunarCrush plugin in the Claude marketplace lists eleven tools. In the order its listing gives them, they are `List`, `Cryptocurrencies`, `Stocks`, `Topic`, `Creator`, `Post`, `Topic_Time_Series`, `Topic_Posts`, `Search`, `Fetch`, and `Authentication`. LunarCrush is the plugin that adds real-time social media data to searches.